**Q: What does a 1M token window on Claude Sonnet 4 do for someone analyzing a large codebase?**

A: Anthropic listed large-scale code analysis as one of the use cases when it announced 1 million tokens of context for Claude Sonnet 4 on August 12, 2025. The idea is to load an entire codebase, including source files, tests and documentation. According to Anthropic, Claude Sonnet 4 can then understand the project's architecture, identify cross-file dependencies, and suggest improvements that account for the complete system design. Anthropic said the window can take codebases with over 75,000 lines of code in a single request.